Slack Enterprise Grid, which places several workspaces under one company, affects ownership in the Claude Tag API (beta, Claude Enterprise organizations only) without being part of the API. The Grid isn't a resource there and has no ID in it. While your organization's connection to a Grid is active, your organization also owns each workspace in the Grid that no other organization has connected. A workspace that another organization has connected falls outside that rule.